Noor is contributing a helper (hand-written public code on the generated client) to anthropic-sdk-typescript that feeds one API response into the next request. She needs to decide how to copy the data, how to express "nothing here", and whether she may edit the list her caller handed in.

The repository's CLAUDE.md answers each question. API output going into a new request is carried across as raw data, because rebuilding it from typed properties drops whatever the current version doesn't model. A value meant to be omitted has its key left out rather than being sent as `null`, since the API can treat the two differently. An empty list is a real value and isn't treated as absent. Finally, a helper never changes a list or map the caller passed, so Noor copies the caller's list first and works on her copy.